**Risk register: automated jobs that touch admins through the Claude Admin API**

This register covers a Claude Console organization that is considering a job able to *manage admins*, which means inviting an admin, giving a member the admin role, or changing or removing an admin.

**Risk 1: the chosen credential can't do the work.** The `org:admin` scope alone doesn't settle it. An access token from a federation rule is unable to manage admins even when it holds that scope. An access token from signing in with the `ant` CLI is able to, if the user is an admin and, where IP allowlisting is on, the token is used from an address on the list.

**Risk 2: the exception widens the damage from a leaked key.** An API key can manage admins only after an admin turns on **Allow API keys to perform sensitive actions**. For a personal key or service account key, the linked account must be an admin as well. With the setting on, whoever finds a leaked key can also perform sensitive actions, the requests that otherwise need an access token. Mitigation: turn the setting off once nothing needs it.

**Risk 3: API keys get enabled.** Enabling a key is one of those sensitive actions, whether through `POST /v1/organizations/api_keys/{api_key_id}/enable` or through `POST /v1/organizations/api_keys/{api_key_id}` with `"status": "active"`. By default both need an `org:admin` access token, so the exception in risk 2 relaxes this protection too.

**Risk 4: a sync job strips admins.** A script that copies members and roles from an identity provider or HR system can remove admins or take away their role once its credential can manage admins. Mitigation: check how the script treats admins.